In a language-tutoring app, a student sends a message just before the connection to the agent drops. After the app reconnects, that message stays marked "waiting" even though the agent has since dealt with it.

The app uses Claude Managed Agents and rebuilds its state from the session history, recording every event ID as seen. The student's message was still queued when the history was read, so it had no `processed_at`, the timestamp set when an event finishes processing. The stream sent it once it was processed, but deduplication discarded it because the ID was already recorded.

While reading history in the TypeScript SDK, skip queued events and leave them out of the seen set:

```ts
for await (const event of client.beta.sessions.events.list(session.id)) {
  if (!event.processed_at) continue // still queued
  seenEventIds.add(event.id)
  handle(event)
}
```

The live stream delivers the skipped event after processing, and the app's `handle` function receives it then.